The eligibility-criteria guidelines in the NIH/FDA protocol template, which is bundled with the clinical-trial-protocol skill in the anthropics/healthcare repository, apply to Sections 5.1 (Inclusion Criteria) and 5.2 (Exclusion Criteria). They ask that the criteria define the participant characteristics required for study entry or enrollment and identify the specific laboratory tests or clinical characteristics used for enrollment or exclusion. They also ask that the study intervention's risks be considered while developing the criteria, so that risks are minimized.